**Gates 1 to 3 of Chain 1**

Chain 1 is a sequence of steps with approval gates in Anthropic's Claude for Manufacturing plugin, and the `quote-build` skill lists its gates. Gate 1 is the estimator sending the open questions, at step 4. Gate 2 is confirming the bid/no-bid decision, at step 5. Gate 3 is confirming the design, the tolerance reading and the operation list, at step 8. Within Chain 1, no line is priced without Gate 3 or a recorded override, and that holds for a repeat part as well.